**The Cube: Extending Machine-Learning Predictions at Cox Communications**

Cox Communications, the third-largest cable provider in the United States, has a project it calls The Cube. Eric Pace, the company's Head of AI, described it in a Q&A with Anthropic published June 25, 2026, as "a six-layer set of data and AI-generated inferences about customer behavior." The Cube was built on top of the classic machine learning and data science that Cox already had.

Pace explained Claude's contribution through churn, meaning the loss of customers. A classic machine-learning model can produce a churn prediction. Claude, in Pace's account, supplies the layer above that output. It extends the prediction, makes it situational and aware of context, and then lays out all the situations in which the churn needs to be treated. The reason for this extra layer, in his words, is that "churn isn't treated equally in every scenario."

The idea was hard to communicate inside the company. Pace raised The Cube while answering a question about bringing skeptical leaders along, and he said that people who hear about extending machine-learning models ask what that even means. His method was repetition: tell the same story "a thousand times," get Claude to help rewrite it, and hold the conversation once more. He watched for the point when the idea clicked in the room and colleagues began offering ideas. That, he said, was the moment to go and build something together.